A small agency is bidding for a contract, and the client asks for evidence that the lead developer really completed a course on Claude. The developer knows an emailed image could look edited and wants something the client can check independently.

Claude Academy provides this with every completion badge, the record issued after a learner passes a course's required quizzes. Each badge has its own public verification link. The developer may share it anywhere, including the proposal document, an email or a portfolio site, and anyone holding the link can confirm that the badge is genuine. The verification page also shows the issue date.

Earned badges are listed on Your learning at academy.claude.com. The link survives a name change on the badge but stops working if the badge is deleted.